**Q: I keep seeing "StockPilot" mentioned alongside Code with Claude. What is it, and where does it live?**

StockPilot is the sample inventory-management agent used in "Compose multi-agent systems with Skills and MCP", Workshop W5 of Code with Claude 2026. The workshop runs 45 minutes. Its materials are published in Anthropic's GitHub repository anthropics/cwc-workshops, which collects materials from Anthropic-run Code with Claude workshops, and StockPilot is in the `agent-decomposition/` folder. The materials carry the notice "Workshop materials. Not maintained and not accepting contributions." You can clone them and work through the exercise, but you should not expect fixes or plan to submit changes.